**Interview debrief synthesis in Claude Cowork**

Interview debrief synthesis is an HR use case from Claude Academy that takes about 10 minutes in Claude Cowork. Cowork reads the scorecards that interviewers submitted for a candidate and writes a debrief brief, a summary for the meeting where the interview panel discusses that candidate. The brief sets out where the panel agreed, where it split and what still has to be resolved. It carries no hire or no-hire recommendation, since that decision stays with the panel.